**Background tasks stopped while a Claude Code session sat idle**

On macOS and Linux, you may return to Claude Code and find that background tasks ended while you were away. One cause is memory: if the operating system signals critical memory pressure, the session has been idle for 30 minutes or more, and neither a turn nor a subagent is running, Claude Code stops those tasks. Check the debug log for the reason, which it also gives when a pressure event left tasks alone. To disable this behavior, set an environment variable:

```bash
CLAUDE_CODE_DISABLE_BG_SHELL_PRESSURE_REAP=1
```